With only a short slot on the finance controller's calendar, Mei has to decide how much of the ledger system's rule list to put in front of him. She could show the doubtful rules alone or the whole list.

In the code-modernization plugin for Claude Code, the second argument of `modernize-review`, its scope, picks among the rules not yet decided:

- `flagged`, the default, covers rules of priority P0 that have a suspected defect, an SME (subject-matter expert) question or less than High confidence. It also covers any rule named in the open questions of the brief.
- `p0` covers every P0 rule.
- `all` covers every rule.

If Mei gives only the system name, the review uses `flagged`. Passing `ledger p0` widens it to every undecided P0 rule, and `ledger all` to everything still undecided.